**`McpSdkServerConfigWithInstance` (TypeScript Agent SDK)**

`McpSdkServerConfigWithInstance` is the configuration for an in-process MCP server in the TypeScript Agent SDK. It is the object that `createSdkMcpServer()` returns, holding `type: "sdk"`, a `name`, an `instance` of `McpServer` and an optional `timeout`. The developer may add a `tools` list of `McpServerToolPolicy` entries, each setting the permission policy for one tool. That list requires Agent SDK v0.3.301 or later.

```typescript
type McpSdkServerConfigWithInstance = {
  type: "sdk";
  name: string;
  timeout?: number;
  tools?: McpServerToolPolicy[];
  instance: McpServer;
};
```